Three behaviors change when an agent workload moves from Anthropic's first-party service to an AWS account. A session that has run for 6 hours without user events must be reauthenticated, a session on a self-hosted environment can't attach memory stores, and a self-hosted worker authenticates with AWS IAM (SigV4) or an AWS Console API key. These are the ways Claude Managed Agents on Claude Platform on AWS departs from the first-party version. Multiagent orchestration, webhooks, scheduled deployments, credential vaults, memory stores, self-hosted sandboxes, agents, environments and sessions are all available there.